A back end that bills every linked customer through its own operator service account has no immediate use for per-customer credentials, so discarding them can look harmless. In the Linked billing beta of Claude Platform OAuth, keep them: a later move to a separate credential for each customer needs the `access_token` and `refresh_token` from the code exchange. That exchange returns them a single time. The only route to a lost refresh token is to unlink the customer, who must then link once more.